**Troubleshooting: a `List` result has the wrong page type in the Anthropic Go SDK**

*Symptom.* Go code that uses the beta organization services in anthropic-sdk-go fails to compile when the result of `client.Beta.Organization.Invites.List` is assigned to a `*pagination.PageCursor` variable, or when a service account or external storage list is assigned to a `*pagination.Page` variable.

*Cause.* These `List` methods return two different page types from the `pagination` package.

- `Invites.List` takes `anthropic.BetaOrganizationInviteListParams`, calls GET /v1/organizations/invites, and returns `*pagination.Page[anthropic.BetaOrganizationInvite]`.
- `ServiceAccounts.List` takes `anthropic.BetaOrganizationServiceAccountListParams`, calls GET /v1/organizations/service_accounts, and returns `*pagination.PageCursor[anthropic.BetaServiceAccount]`.
- `ExternalStorage.List` calls GET /v1/organizations/external_storage and returns `*pagination.PageCursor[anthropic.BetaExternalStorage]`.
- `ServiceAccounts.Workspaces.List` returns a `*pagination.PageCursor` as well.

*Fix.* Declare each variable with the type that its method returns.

```go
var invites *pagination.Page[anthropic.BetaOrganizationInvite]
var accounts *pagination.PageCursor[anthropic.BetaServiceAccount]
var storage *pagination.PageCursor[anthropic.BetaExternalStorage]

invites, err = client.Beta.Organization.Invites.List(ctx, inviteQuery)
accounts, err = client.Beta.Organization.ServiceAccounts.List(ctx, accountParams)
storage, err = client.Beta.Organization.ExternalStorage.List(ctx, storageParams)
```

*Related mismatches.* A wrapper that assumes one shared method set for these services also fails. `Invites` offers only `New`, `Get`, `List` and `Delete`, under `/v1/organizations/invites`. `ExternalStorage` offers `New`, `List`, `Get`, `Update`, `Delete` and `Activate`. The creation calls take different params types too. `ServiceAccounts.New` posts `anthropic.BetaOrganizationServiceAccountNewParams` to /v1/organizations/service_accounts, and `ExternalStorage.New` posts `anthropic.BetaOrganizationExternalStorageNewParams` to /v1/organizations/external_storage and returns `*anthropic.BetaExternalStorage`.